**Q: Quick check on styling in `differentiation.json`: one theme covers the whole set, but a single worksheet can still differ?**

A: Right on both counts. On the Word path of the `k12-lesson-differentiation` skill, the top-level `theme` applies to all four documents, which are `teacher_plan`, `worksheet_group_a`, `worksheet_group_b` and `worksheet_group_c`. The schema gives the field this shape:

```
theme: {primary: "#…"}
```

Per-document `theme` overrides remain available, so one document can carry its own theme while the others use the top-level one. Like any other change on the Word path, a styling change is made in `differentiation.json` and re-rendered rather than edited into a generated document.